Five background jobs at an online bookstore share one Claude API key: a catalog tagger, a review summarizer and three others. When the operations lead asks which job made a batch of calls, nobody can say, and the team has started keeping a spreadsheet of who copied the key.

Service accounts address this. The distinction is that a workspace API key *is* a credential, while a service account *has* credentials. A service account (`svac_...`) is a named, non-human identity in the Anthropic organization, and a service account key or a token from Workload Identity Federation acts as it. Since each workload authenticates as a named service account, auditing which workloads acted as which service account becomes easier. The bookstore could create an account for each job, such as one for the tagger, and have each job authenticate as its own.